When a current research project runs into trouble, Anthropic's bio-research plugin offers four lines of response. Planning decision points and shifting between execution and strategic thinking is Decision Tree Navigation (Skill 5). Fixing a single parameter at a time while others float is Parameter Strategy (Skill 4). Treating a problem as an opportunity for growth is Adversity Response (Skill 6), and finding ways around obstacles is Problem Inversion (Skill 7). These modules make up the "Troubleshoot a Problem" workflow of the scientific-problem-selection skill in anthropics/knowledge-work-plugins.